A support technician gets a ticket saying a company plugin in Claude "changed recently", and he needs to see its release history. The Claude API offers two beta calls for Plugin versions:

```
GET /v1/organizations/plugins/{plugin_id}/versions
GET /v1/organizations/plugins/{plugin_id}/versions/{version}
```

List Plugin Versions, the first call, returns a Plugin's versions newest first, so the latest addition sits at the start of the results. Get Plugin Version, the second, retrieves a single version, and it works in two ways: it can fetch one version by its ID, or it can fetch the Plugin's newest version. The technician lists the versions to see the sequence, then retrieves the particular one he wants to examine.